**Q: I keep seeing "Bundles" mentioned for Claude Tag in Slack. What are they?**

In Claude Tag, a Bundle is a named set of access. It can group things such as connectors, repositories, plugins, credentials, and domains, and it can optionally carry instructions for Claude. Once you attach the Bundle to a Slack channel or a Slack workspace, Claude can work with that team's tools there. A Bundle named Support tools, for example, might cover an issue tracker and a runbooks repository, with an instruction to check the runbooks before answering customer questions. You can manage attachments with the Claude Tag API, a beta API that only Claude Enterprise organizations can use.